Hoping to fill in the second storage field some other day, a developer at a surveying firm leaves it blank while configuring the workspace for an internal field-report formatter.

The Claude Console won't accept that for Enterprise Frontier Safeguards (EFS, in beta) on Claude Models on Google Cloud (Anthropic managed). Turning on EFS involves two storage settings, and both take the same bucket:

1. Select the firm's bucket under **Sealed Safety Data storage**.
2. Select that bucket again under **Safety Case and Transcript storage**.

With no bucket in the second setting, the save fails. The choice also sticks: once a bucket is saved under **Safety Case and Transcript storage**, that setting can't be cleared for as long as the workspace is on EFS.